**Q: Honest question: what do people actually build with Agent Skills on the Claude API? I'm a solo developer and it sounds like an enterprise thing.**

They fit solo work as well as company work. An Agent Skill is an organized folder of instructions, scripts and resources that extends what Claude can do.

As an individual, you might package your own document templates, a specialized data pipeline, or the conventions you follow for generating and deploying code. Organizations use the same mechanism to apply brand formatting to documents, to structure notes and reports around company templates, and to run analytical procedures specific to the company. Either way, you upload the Skill and reference it in the Messages API `container` parameter with the code execution tool enabled.